The agents-md mod, which lets Claude Code read `AGENTS.md` as project instructions, limits its telemetry rows to counts and closed choices. No row holds a path or any file text. Every row goes through `$.telemetry.log`, and `$.telemetry` is the noun of Claude Code's telemetry plugin. Where that plugin is not seated, the calls find no noun and are dropped without a trace, and nothing else about the mod changes.